**Getting only the groups whose names start with a certain word**

*We name our groups things like "Engineering Team", and I'd love to fetch just the engineering ones from the Claude API instead of downloading everything and filtering in my script. Does the compliance groups call support that?*

It does, through `name_prefix`. This optional string query parameter of List Compliance Groups (`GET /v1/compliance/groups`) filters groups by name prefix, meaning the beginning of the group's name:

```bash
curl "https://api.anthropic.com/v1/compliance/groups?name_prefix=Engineering" \
    -H 'anthropic-version: 2026-10-21' \
    -H "Authorization: Bearer $ANTHROPIC_COMPLIANCE_API_KEY"
```

If you don't supply it, `name_prefix` defaults to an empty string (`""`). You can combine it with the endpoint's other optional query parameters, `limit` and `page`.